**Why a platform's Console spend for a linked customer can look small**

A platform may see heavy usage for a customer alongside a low spend number. The explanation is that the number reflects only the amount the platform covered for that customer, and leaves out whatever Anthropic billed to the customer's own Claude Console organization. This is how the Claude Console reports linked billing, the beta feature in which customers link their organization to a platform's app through OAuth and get billed directly. To open this view, pick the customer from the list on the Console's User profiles page.